The head of support at a travel agency has been told to pick an AI model for customer conversations. Spec sheets don't tell her how a reply will feel to an upset traveler, so she looks for a company that has compared models directly.

Chatbase, a customer support platform, built a comparison tool that let its customers test different AI models side by side. According to Anthropic's case study, which names no particular model version, the tool revealed Claude's superior conversational abilities. Chatbase founder Yasser Elsaid described the difference: "Claude is more conversational and provides more details - it asks questions at the end, trying to see if the problem was solved. Other models are less warm, just straight to the point, not really conversing with the person." Those are Elsaid's observations, and they concern tone, detail and follow-up questions.